**Troubleshooting: the charts mod is missing from Claude Code**

*Symptom.* You expect Claude to draw charts in a Claude Code session, but you can't tell whether the feature is present.

*Background.* A mod is a plugin made of JavaScript or TypeScript event handlers that run inside Claude Code. Some of Claude Code's own features are built-in mods, and charts come from one named `cc-plugin-easel`. It gives Claude a tool for drawing charts, and it can chart MCP results automatically when they arrive in a supported time-series format, such as a Prometheus range query result.

*Step 1: look for the mod.* At the Claude Code prompt, run:

```
/plugin
```

Open the **Built-in** tab and search for `cc-plugin-easel`. On versions before v2.1.333, search the **Installed** tab instead. The `mods active` line won't settle the question, because it omits built-in mods.

*Step 2: if the search finds nothing, check the requirements.* The mod is on only in sessions that meet its requirements, which include these:

* **Sign-in.** You need to be signed in with a claude.ai subscription.
* **Version.** Claude Code must be v2.1.321 or later. Team and Enterprise have a higher minimum, v2.1.326.
* **Platform.** The session must run on macOS, or on Linux outside WSL (Windows Subsystem for Linux). Linux inside WSL doesn't qualify.

These three are examples of what to check, and the list isn't necessarily complete.

*Related controls.* Once the mod appears, you can disable it in `/plugin`. To keep the chart tool but stop only the automatic charts, turn off **Auto charts** in `/config`.